**I need a mock response for unit-testing tool search on the Claude API. What sequence of blocks should a simple weather lookup contain?**

Model it on Anthropic's San Francisco weather example, where the assistant's `content` has five blocks in this order:

1. `text`, announcing a search for tools.
2. `server_tool_use`, the search, named `tool_search_tool_regex` with the pattern `weather`.
3. `tool_search_tool_result`, referencing `get_weather`.
4. `text`, saying a weather tool was found.
5. `tool_use`, the call to the discovered tool.

The last block looks like this:

```json
{
  "type": "tool_use",
  "id": "toolu_01XYZ789",
  "name": "get_weather",
  "input": { "location": "San Francisco", "unit": "fahrenheit" }
}
```

The response finishes with `stop_reason: "tool_use"`. Your test should confirm that the code returns a `tool_result` for the `toolu_...` call and none for the search's `srvtoolu_...` ID.